Streaming a Claude response that follows a hand-written JSON schema takes a different argument after moving to `anthropic` Python SDK 1.x. Code from 0.x could give the dict to `output_format`; version 1.x answers that with a `TypeError`, and treats a TypedDict the same way. The fix is to nest the dict under `"format"` in `output_config`. The helpers affected are `messages.stream()`, `beta.messages.stream()` and the token counter `messages.count_tokens()`.

```python
with client.beta.messages.stream(
    ...,
    output_config={"format": {"type": "json_schema", "schema": schema}},
) as stream:
    message = stream.get_final_message()
```